**We already have a guardrail on our Bedrock upstream in the Claude apps gateway. If I add Mantle, the guardrail will just cover that traffic too, right?**

It won't, and the gateway won't boot in that configuration. The `mantle` upstream provider sends inference to Amazon Bedrock's Mantle endpoint, and the Claude apps gateway applies no Bedrock guardrail to the requests it sends there. If `gateway.yaml` lists a `mantle` upstream while any `bedrock` upstream sets `guardrail`, the gateway refuses to start. One gateway configuration can therefore have a Mantle upstream or a Bedrock guardrail, but not both.

Should you go with Mantle, check versions first: the `mantle` provider requires Claude Code v2.1.283 or later on every gateway replica.